To find out which workspace joined or left which telemetry destination's workspace list, two strings on the activity record are enough. The workspace's tagged ID, for example "wrkspc_01HX...", is in `workspace_id`, and the destination is given by `telemetry_destination_id`. The Compliance API feed at `GET /v1/compliance/activities` includes both fields on additions (`platform_telemetry_destination_workspace_added`) and on removals (`platform_telemetry_destination_workspace_removed`).

```json
{
  "type": "platform_telemetry_destination_workspace_removed",
  "telemetry_destination_id": "tdst_01HX...",
  "workspace_id": "wrkspc_01HX..."
}
```